**`run_team` and its two latency arguments**

`run_team` is the async Python function that runs the lead-and-helpers agent team in the Claude Cookbook notebook "Multi-agent teams under latency pressure and budgets". Its keyword arguments select the arm, meaning the variant being compared. `latency_pressure=True` adds a time-matters sentence to the prompts. `latency_budget_seconds` puts a budget on the clock line that agents see, 60 seconds in this example. `QUESTION` is the task string given to the lead agent.

```python
# latency pressure arm
result = await run_team(QUESTION, latency_pressure=True)

# latency budget arm
result = await run_team(QUESTION, latency_budget_seconds=60)
```